A superintendent of a small rural district in the United States is drafting next year's budget. Her teachers keep asking for an AI assistant, but there is no money set aside for new software, and she needs to know whether anything is available at no cost and for how long.

Claude for Teachers addresses her situation. It is available to U.S. K-12 schools and districts, meaning those that teach kindergarten through twelfth grade, as a free Enterprise offering. The free period carries two conditions: it applies to qualifying organizations, and it runs through July 30, 2028. For her budget, that means confirming that the district counts as a qualifying organization and noting July 30, 2028 as the last date that the free offer covers.